A platform engineer at a logistics company maintains several proxies and helper processes that log and check agent traffic. Every time a team adopts another gateway, he rewrites the same logging and checking logic, because nothing built for one setup runs in the next.

This repeated work is the reason the Model Context Protocol (MCP) Interceptors Working Group exists. Its charter, dated 2026-04-21, describes a sprawling landscape of sidecars, proxies, and gateways for cross-cutting concerns that are largely non-reusable and non-interoperable, and calls the result an M × N integration problem. The group's answer is to produce specification extensions and reference implementations that define interceptors, components that validate or transform context, as a new MCP primitive. The engineer can read the motivation in SEP-1763, which was still a Draft on that date.